# Advisor pairings for Haiku, Sonnet 4.6, Sonnet 5 and Opus 4.x executors

The advisor tool is a beta server-side tool of the Claude API (beta `advisor-tool-2026-03-01`). It involves two models. The executor is the request's top-level `model` and generates most of the tokens. The advisor is the `model` field inside the tool definition and is consulted for planning. An invalid pair returns `400 invalid_request_error`.

Seven executors share a core of thirteen advisors: `claude-mythos-5-2`, `claude-fable-5-2`, `claude-mythos-5-1`, `claude-fable-5-1`, `claude-mythos-5`, `claude-fable-5`, `claude-opus-5-6`, `claude-sonnet-5-6`, `claude-opus-5-5`, `claude-opus-5`, `claude-opus-4-8`, `claude-opus-4-7` and `claude-sonnet-5-5`. They differ only in what they add to that core.

| Executor | Advisors accepted beyond the core |
|---|---|
| `claude-opus-4-7`, `claude-opus-4-8` | None |
| `claude-sonnet-5`, `claude-haiku-5-5` | `claude-sonnet-5`, `claude-haiku-5-5` |
| `claude-opus-4-6` | `claude-sonnet-5`, `claude-haiku-5-5`, `claude-opus-4-6` |
| `claude-haiku-4-5`, `claude-sonnet-4-6` | `claude-sonnet-5`, `claude-haiku-5-5`, `claude-opus-4-6`, `claude-sonnet-4-6` |

Each row contains the one above it. Claude Opus 4.7 and Opus 4.8 have thirteen options, Claude Sonnet 5 and Haiku 5.5 have fifteen, Claude Opus 4.6 has sixteen, and Claude Haiku 4.5 and Sonnet 4.6 have seventeen.

Model family names do not predict these results. A `claude-opus-4-6` executor can be advised by `claude-haiku-5-5` or `claude-sonnet-5`, yet a `claude-haiku-5-5` or `claude-sonnet-5` executor cannot be advised by `claude-opus-4-6`, nor by `claude-sonnet-4-6`. A `claude-opus-4-7` executor and a `claude-opus-4-8` executor can each advise the other. Among these seven executors, `claude-haiku-4-5` never appears as an advisor, not even for itself, while `claude-sonnet-4-6` can advise itself.